**Seeing the line Claude is talking about**

Whenever Claude Code mentions a file and line number, Hana, a mobile developer, copies the path, switches to another window and scrolls to the spot. By the time she returns she has lost her place in the reply.

Click to view, added in Claude Code 2.1.335 (December 3, 2026), removes that trip. Clicking a file path in a reply or in a tool row shows the file beside the chat, positioned at the line named.

Three conditions apply together. Claude Code must be in fullscreen and outside VS Code, the session must be in a git repository, and the window must be 110 columns or wider. If Hana clicks a path in her narrow split terminal and no file appears, she should widen it to at least 110 columns and confirm the other two conditions.